**I assumed adding tasks to an MCP server was all-or-nothing and had to be timed with a client release. Was that the original intent?**

The intent was the opposite. SEP-1686, the Model Context Protocol (MCP) proposal created 2025-10-20 for tasks (call-now, fetch-later requests), explicitly allowed partial support, so a server could offer tasks on some requests and not on others. Its adoption path had servers adding support incrementally, beginning with high-value request types, while clients used tasks opportunistically wherever they were supported. Client and server updates required no coordination. Since SEP-1686 documents the experimental feature from the `2025-11-25` specification and doesn't reflect later changes, confirm today's rules in the current MCP specification.